**Letting a plan steer tool choice**

A research-and-fix agent often needs to look something up online, decide on a strategy, and then run a command in the developer's own environment. On the Claude Messages API, the executor model (the faster model doing the work) can do all three in the same turn. The strategy comes from a stronger model reached through the beta advisor tool, type `advisor_20260301`, and that advice can inform the executor's next tool pick. To set this up, put the server-side tools, the client-side tools and the advisor together in a single `tools` array.